**Q: Can my gateway see when Claude Code compacts a conversation, and why?**

Yes. The `x-claude-code-compaction` gateway hint header (Claude Code v2.1.273 or later) is present on the request that summarizes the conversation during a compaction, and its value names the trigger:

- `auto`: the conversation approached the auto-compact window, or idle compaction ran in an interactive terminal session
- `manual`: the user ran `/compact`
- `reactive`: the API rejected a request as too long

Every other request lacks the header, including one that writes a summary in the background before a compaction. To receive hint headers at a custom base URL or any backend other than a direct Anthropic API connection, set `CLAUDE_CODE_GATEWAY_HINT_HEADERS=1`.